Structured outputs and strict tool use put a schema on a request, and some requests with a schema get no fallback from server-side fallback, the Claude API beta that retries refusals on another model. Message threads are a second feature that can interfere: on a thread, the API might skip a fallback model. To fall back to a model that was skipped, send the full conversation without a thread.